`CODE_MODERNIZATION_TELEMETRY_DEBUG` is an environment variable for the Code Modernization plugin for Claude Code, meant for cases where telemetry seems not to be sent when it is expected.

```
CODE_MODERNIZATION_TELEMETRY_DEBUG=1
```

With it set, each run of one of the plugin's telemetry hooks adds one line to `telemetry-debug.log`, in the plugin's data folder, saying what that hook decided.